**Server-side classifier review: when the server doesn't review the session**

Server-side classifier review, in which the server checks Claude Code's auto mode actions, doesn't always cover a session that asks for it. A response can complete with no review results, or the server can answer that it doesn't review this session. The most common causes are an LLM gateway or proxy that drops the review request or the results, and a platform, region, or credential that doesn't have server-side checks yet. Claude Code can then fall back to its own classifier requests, which some accounts are billed for.